**Q: My hookify rule never fires. I assume it's because I haven't restarted since creating it?**

A restart isn't the fix, because hookify plugin rules take effect immediately with no restart needed. When a hook isn't triggering, the hookify help advises three checks. First, make sure the rule file is in the `.claude/` directory. Second, verify that its frontmatter, the YAML settings at the top of the file, has `enabled: true`. Third, confirm that the pattern is valid regex. You can test a pattern from the command line with this one-liner, replacing `your_pattern` and `test_text` with your own values:

```bash
python3 -c "import re; print(re.search('your_pattern', 'test_text'))"
```